**Claude for Foundation Models: the Swift package for App Attest**

Claude for Foundation Models is Anthropic's Swift package for Apple Foundation Models, and it is where an iOS or macOS app configures App Attest. App Attest is the authentication method in which each installation proves to Anthropic that it is a genuine, unmodified build and receives a short-lived access token for the Claude API. The app passes the client ID (`clid_...`) of its app integration, created in the Claude Console, to this Swift API:

```swift
.appAttest(clientID:)
```

The package is in beta. It requires the OS 27 betas, and its APIs might change during the beta.